# How to Set Up the Apollo Plugin in Claude Code and Look Up a First Lead

The Apollo plugin brings Apollo.io prospecting and lead enrichment into Claude Code. It configures the Apollo MCP Server automatically during installation, so these steps involve no manual server setup and no config files.

**Step 1. Add the marketplace.** In Claude Code, run:

```
/plugin marketplace add apolloio/apollo-mcp-plugin
```

**Step 2. Install the plugin.**

```
/plugin install apollo@apollo-plugin-marketplace
```

**Step 3. Restart Claude Code.** The restart ensures that the MCP server starts correctly.

**Step 4. Authenticate with your Apollo account.** The Apollo MCP Server supports OAuth, and the login takes place in your browser. Run:

```
/mcp
```

Select the **Apollo** server, click **Authenticate**, and complete the Apollo.io login in the browser. All of the plugin's commands are then ready to use.

**Step 5. Enrich a lead.** Use the `/apollo:enrich-lead` skill and give it a name, a company, a LinkedIn URL or an email address. It returns a complete contact card that holds the person's email, phone, title and location, along with company details and suggested next actions. An exact name is not required, because the skill handles fuzzy lookups such as "CEO of Figma". When an exact match fails, it falls back to search. People enrichment costs 1 Apollo credit per person.